Asked to check a museum's exhibit pages for broken layouts, an agent types a browser command in the shell, finds nothing and reports that no browser exists. The developer nearly adds a download step. Chromium is in fact present in the cloud sandbox of Claude Managed Agents (beta), the Linux container behind `cloud` environments. It lives at `/opt/pw-browsers/chromium` and is not on `PATH`, which explains the failed lookup.

The browser is there for Playwright, a browser automation library pre-installed for both Python and Node.js. The sandbox sets this variable, so those packages find Chromium without configuration:

```bash
PLAYWRIGHT_BROWSERS_PATH=/opt/pw-browsers
```

The developer should tell the agent to drive the pages through the pre-installed Playwright. Python scripts need to run with `python3`, the interpreter for which the package is installed.